Identity provider and HR sync scripts copy members and their roles from another system into a Claude Console organization through the Admin API. Their risk depends on the credential they hold. If that credential can manage admins (invite an admin, give the admin role, or change or remove an admin), the script is able to remove your admins or take their admin role away. Check how such a script treats admins whenever its credential has that ability.